# Design note: Slack edits, deletions, and the Claude Tag transcript

A Slack thread and a Claude Tag session's transcript are two separate records. Claude Tag is Claude working in Slack channels, and the transcript is the stored record of the session bound to a thread. Changing what Slack displays does not rewrite that transcript. Three cases show the difference.

**An edit adds to the record.** Every time someone edits a message in the thread, Claude gets a note containing the old text and the new text. The transcript then holds both versions, so the original wording remains in what Anthropic stores. The edit has no power to address Claude: it does not begin a task, and putting `@Claude` into the edited text does not change that.

**A deleted reply is invisible as an event.** Claude is not told that the deletion happened. It goes on with the text it read earlier, and the reply remains in the transcript although it has disappeared from Slack.

**Deleting the first message ends the session.** Of the two kinds of deletion, this is the one that affects the work. Claude stops working in that thread and the session closes, with or without replies under the message. Whatever Claude had pushed or posted by then persists, and picking the task back up means starting a new thread. Closing archives the session and does not erase it. The transcript, which still contains the deleted first message, remains with the channel's Claude data until that data is deleted.